**Q: One coworker can't find Google Drive in her connector menu at all, while another sees a connector but one of its tools is gray. Are these different problems?**

They match two kinds of restriction for members on custom roles in Claude Enterprise plans. When an entire connector is blocked for a member's role, it doesn't appear in their connector menu. When only a tool is blocked on a connector that remains visible, the tool is grayed out in their connector settings with the message "This tool is not enabled for your role. Contact your administrator." Role-level access is set on the Connectors tab of the role editor, where a connector set to Custom lets each tool be configured individually.